**`model_changed` cache miss reason**

`model_changed` is the `type` of the `CacheMissModelChanged` object, one possible value of `diagnostics.cache_miss_reason` in a Claude Messages API response. It applies to a request whose `model` or `speed` differs from the previous request's. The object also has `cache_missed_input_tokens`, the approximate number of input tokens that would have been read from cache had the prefix matched the previous request.